**Checking a script's numbers against the portal**

Wei, a developer at a public health agency, wrote a script that reads usage and estimated cost from the Analytics API. To verify it, she asked an organization owner to compare her weekly totals with the **Overview** tab of the **Analytics** page in the Claude government organization admin portal. The numbers didn't line up, and she began hunting for a bug.

**Overview** is the wrong yardstick. The right one is the **Breakdown** tab, which is in beta: for the same days, its totals match the Analytics API. Both of them can differ from the totals on **Overview**.

The owner should select **Breakdown** under **Usage > Analytics**, set **First day** and **Last day** to the days Wei's script requested, and click **Apply**. They should remember that **Breakdown** uses UTC days and runs one to two hours behind.